An interview, a web page or a ready-made template can each be the starting point for building an agent on Claude Managed Agents, and one command covers all three. The argument selects the route. Leaving it off runs the interview, passing a URL lets that page take the interview's place, and passing a quickstart name such as `deep-researcher` uses the matching template. The command is `/claude-api managed-agents-onboard`.